A robotics club mentor wanted to know where the starting material for the Code w/ Claude 2026 Makers Station came from, and whether she would need to collect the pieces one by one. She would not. The project files are downloaded from a GitHub repo, and the download carries three things: the full suite of pre-made projects, the dependencies, and the Claude Code skill.

Downloading these files is the first step of the Makers Station instructions, ahead of connecting the M5Stack Cardputer and opening Claude Code. When the short list of steps left her with questions, the place to look was the full README in the same GitHub repo, which gives step-by-step details.